If a workspace that nobody set up by hand appears in a Claude Console organization and doesn't allow you to create API keys, it is the workspace named "Claude Code". It shows up after a member's first sign-in, when Claude Code creates an API key for that person. Manual key creation is unavailable there because the workspace is reserved for authenticating and using Claude Code.